Rosa runs a small furniture shop and has just started paying for search ads on Bing. She uses Claude for other office work and wonders whether there is an add-on covering the whole range of her ad chores, from checking the account to writing up results.

The Claude marketplace lists a plugin for this purpose, Microsoft Ads Skills by PaidSync.ai. It provides skills for Microsoft Advertising, also known as Bing Ads, in six areas: an account audit, search terms and negatives, a UET and conversion goal check (UET being the tag used for conversion tracking), a Google Ads import check, a Search campaign build and a results recap. Those areas match the chores on Rosa's list. To get the plugin, she opens its page in the Claude marketplace and selects "Add to Claude".